"Revenue grew 15% to $1.2B" is preferred over "Strong revenue growth" because the figure comes first. Alongside leading with numbers, an earnings update report should write "vs." rather than spelling out "versus", stay direct and concise, and concentrate on what's new. These instructions make up the Writing Style requirement in the report-structure template of the earnings-analysis skill, which ships with the earnings-reviewer plugin in anthropics/financial-services.